**Ashby in the Claude marketplace**

Ashby is one of the plugins listed in the Claude marketplace, at claude.com/marketplace/plugins/ashby. Its tagline is "Search, analyze, and act on your recruiting data", and its purpose is to connect Ashby to Claude so that a user can work with ATS data. ATS stands for applicant tracking system, the software in which a recruiting team keeps its hiring records.

The listing says that the connection gives instant access to that data, and it names four kinds: the pipeline, candidate profiles, open roles and applications.

What a user does with the data follows the verbs of the tagline. On the searching and analyzing side, the user can ask questions and dig into hiring data. On the acting side, the user can add notes, move stages or send emails. The listing describes these actions as happening directly from the conversation with Claude.

Access rests on OAuth, a standard for authorizing one application to reach data held in another. According to the listing, Ashby links Claude to live recruiting data through secure user-level OAuth. The listing makes two further claims about that arrangement: that the user's existing permissions are respected by every request and every action, and that the user's data stays protected. The permissions claim therefore covers both reading hiring data and changing it.